**`workspace_spend_limit_*` activity types**

The Claude Compliance API endpoint `GET /v1/compliance/activities` uses four types for workspace-level API spend limits and their alerts:

- `workspace_spend_limit_created`: a workspace-level API spend limit was created.
- `workspace_spend_limit_deleted`: such a limit was deleted.
- `workspace_spend_limit_updated`: the limit's amount was changed.
- `workspace_spend_limit_alert_emails_updated`: the workspace's spend limit alert email recipients were updated.

```
GET /v1/compliance/activities?activity_types[]=workspace_spend_limit_updated
```